The Ship Your First Managed Agent workshop from Anthropic needs Python 3.10+, Claude Code and an Anthropic API key; in a workshop, the organiser supplies the key. Setup clones the repository, creates a virtual environment, installs requirements, adds the key to `.env`, generates the log and starts the dashboard, which opens at `localhost:8501`.

```bash
git clone https://github.com/anthropics/cwc-workshops
cd cwc-workshops/ship-your-first-managed-agent

python -m venv .venv
source .venv/bin/activate          # Windows: .venv\Scripts\activate

pip install -r requirements.txt
cp .env.example .env               # then put the ANTHROPIC_API_KEY in .env

python data/generate_log.py        # writes data/app.log (74k lines, not in git)
streamlit run app.py
```